After moving his documentation bot to a newer model, Tomasz finds that his step-by-step log is empty, although the work still gets done. His bot uses the Python Claude Agent SDK, and Claude Code (v2.1.268 and later) supplies the Task tools, `TaskCreate`, `TaskGet`, `TaskUpdate` and `TaskList`, by default only on Claude Opus 4.7, Claude Sonnet 4.6, Claude Haiku 4.5 and earlier models. Without an opt-in, other models produce no `tool_use` blocks for them. This setup for monitoring todos brings them back:

```python
options = ClaudeAgentOptions(
    max_turns=15,
    permission_mode="acceptEdits",
    env={"CLAUDE_CODE_ENABLE_TODO_TOOLS": "1"},
)
```

The `env` entry keeps the Task tools on models where Claude Code otherwise leaves them out, and Python merges it on top of the inherited environment. `max_turns=15` sets the turn limit, and `permission_mode="acceptEdits"` auto-approves file edits. He passes `options` to `query()`.